**`redacted_thinking` and `thinking`: outcomes of removing or changing them**

`redacted_thinking` and `thinking` are the two block types that carry Claude's reasoning through a Claude API tool loop. How an application treats them when returning a tool result determines the outcome:

| Handling | Outcome |
| --- | --- |
| Some blocks of a run edited, reordered, or dropped | 400 error |
| `thinking` kept, `redacted_thinking` dropped | Incomplete turn; a 400 error is possible |
| All thinking blocks dropped | That reasoning is lost, even if no error appears |
| Message sent unchanged | Claude continues from its reasoning |